Priya is the finance lead at a company that sells software and also lists a hardware accessory on Amazon. Each month she asks the marketing team the same thing: are the ads paying for themselves? To answer her, the team could use the Adspirer Advertising Agent, a plugin in the Claude marketplace for running ad platforms such as Amazon Ads and LinkedIn Ads from Claude. Its listing says it tracks five advertising metrics. These are ROAS (return on ad spend), ACoS (advertising cost of sales), CPA (cost per acquisition), CTR (click-through rate) and cost per lead. Priya might look at ROAS and ACoS to weigh spending against sales, at CPA and cost per lead to see what each new customer or prospect costs, and at CTR to see how often people click.